Study protocols in Claude Academy's AI Fluency for Students course are specific instructions that tell an AI learning partner, such as Claude, how to handle a given learning need. Three of the examples are:

- Problem-solving: "Guide me with hints and questions, don't solve it for me"
- Concept review: "Test my understanding with progressively harder questions"
- Exam prep: "Quiz me and explain why wrong answers are wrong (and why correct answers are correct)"